Samuel administers a media company's Google Cloud project, and a teammate asks how to send a file to Claude from there and where the project and workspace belong in the request.

For Claude on Google Cloud (Anthropic managed), the Upload File request puts both the project and the workspace ID in the URL path. The bearer token comes from the `gcloud` command-line tool:

```bash
curl https://claude.googleapis.com/v1/projects/$ANTHROPIC_GOOGLE_CLOUD_PROJECT/locations/global/workspaces/$ANTHROPIC_GOOGLE_CLOUD_WORKSPACE_ID/invoke/v1/files \
    -H 'Content-Type: multipart/form-data' \
    -H 'anthropic-version: 2026-10-21' \
    -H "Authorization: Bearer $(gcloud auth application-default print-access-token)" \
    -F 'file=@/path/to/file'
```

The location segment in this example is `global`. Samuel gives his teammate the values for `ANTHROPIC_GOOGLE_CLOUD_PROJECT` and `ANTHROPIC_GOOGLE_CLOUD_WORKSPACE_ID`, and the shell fetches the token when the command runs.